Loading instructions in two stages keeps a Claude API agent's fixed context small. In the first stage, which is the default state, only a description of the instructions is in context. In the second, reached when a task calls for those instructions, Claude reads the full file. A data agent with guidance on building charts, for instance, would read that guidance in full once charting work comes up. The unit packaged this way is a skill: a folder containing a `SKILL.md` file.